**A desktop automation agent stops at its first request**

A freight company has an agent that operates an old desktop scheduling program. It runs on Amazon Bedrock with Claude Sonnet 5.5 and declares the computer use tool `computer_20251124`. When the developer tests Claude Sonnet 5.6, the request returns a 400 error.

Computer use is the feature that lets the model operate a computer through a tool. Claude Sonnet 5.5 accepts `computer_20251124` on Amazon Bedrock, but Claude Sonnet 5.6 rejects that tool. Computer use on Claude Sonnet 5.6 requires the `computer_toolset_20260801` toolset.

The migration has two parts. He replaces `computer_20251124` with `computer_toolset_20260801`, and he updates the agent loop, the code that carries out the model's actions and returns results. Since this changes the request's tools, he starts new conversations with the toolset. On a cloud platform such as Bedrock, he first checks the platform's model ID and setup.